**Get File Metadata (Claude API, beta Files API)**

Get File Metadata is the operation of the Claude API's beta Files API that retrieves a file's metadata. It uses the `GET` method on `/v1/files/{file_id}`, with `{file_id}` replaced by the ID of the file in question. The Delete File operation has the identical path but uses the `DELETE` method.

```http
GET /v1/files/{file_id}
```